`anthropic-ai/sdk` is the Packagist package name of the Anthropic SDK for PHP, the library that provides access to the Claude API from PHP applications. Packagist is the package registry that Composer, PHP's dependency manager, installs from. The code behind the package is kept in the repository `anthropics/anthropic-sdk-php`. The two names differ, and the Packagist one is what goes into the install command:

```sh
composer require "anthropic-ai/sdk:^1.25.0"
```